Amara runs infrastructure for a research lab. A partner university granted the lab's service account access to one of its own projects, and she wonders whether Claude, which uses that account from Slack, can now get in there too.

It can. A Google Cloud identity connected through Claude Tag's federated agent access lets Claude reach a resource in any project that grants the identity access, including a project outside her organization. The host list doesn't stop this, because a host such as `storage.googleapis.com` serves every Google Cloud customer.

Amara can bind a Principal Access Boundary policy to limit that reach. The policy applies only to the permissions that Google lists for it. She should also allow only the hosts of the services Claude needs, which she edits under **Allowed hosts** in the connection's **Edit connection** dialog.